Owning fifty percent (50%) or more of an entity's outstanding shares is one of three ways that legal entities become linked as a single Contributor to Anthropic's claude-tag-plugins project. The other two are beneficial ownership of the entity and the direct or indirect power, by contract or otherwise, to cause its direction or management. Any one of the three meets the definition of "control" in the project's Individual Contributor License Agreement v2.2.